System prompt selection for the advisor tool, a beta Claude API feature in which an executor model consults a higher-intelligence advisor model mid-generation, depends on the executor and its workload. Give a Claude Haiku 4.5 executor Anthropic's alternative Haiku block when its work is predominantly coding or write tasks. Leave an Opus executor, for example `claude-opus-4-8`, without extra prompting in the normal case, because Opus executors typically call at an appropriate rate. Anthropic's Opus checkpoint block belongs in the system prompt only after you have observed that executor under-calling the advisor.